**`mcp-tunnels-2026-05-19` and `org:manage_tunnels`**

The beta header value `mcp-tunnels-2026-05-19` and the scope `org:manage_tunnels` are what existing integrations use to call the deprecated Claude Admin API endpoint `POST /v1/organizations/tunnels/{tunnel_id}/rotate_token`, which rotates an MCP tunnel's token.

```
anthropic-beta: mcp-tunnels-2026-05-19
```

This pairing keeps working only during the migration window. After that window the endpoint will be removed, and `/v1/tunnels` on the Claude API is its replacement.